`QuestionView` is the React component in `client/App.tsx` that displays preview cards in the Claude Agent SDK's AskUserQuestion HTML previews demo, a TypeScript application. Options from Claude's `AskUserQuestion` tool can carry an HTML fragment in `opt.preview`, and `QuestionView` renders that fragment with `dangerouslySetInnerHTML`. The preview HTML is sanitized with the DOMPurify library.